A creative director asked Claude for a sportswear brand's most-seen ads as inspiration for a campaign. The brand wasn't in the library, so it had to be registered first, and she still doesn't have the ads she came for. Claude is using the QuickDesign skill with the QuickDesign CLI (`@quickdesign/cli`), whose Spy Brands library stores competitor ads.

Once a brand has been added and its identity checked, the skill has Claude continue with whatever the user originally asked for. For this request, that means listing the new brand's active ads sorted by impressions, using the ID from the add:

```bash
quickdesign spy brand-ads <new-id> --status active --sort most_impressions --human
```

Other requests lead elsewhere. Depending on the original task, Claude might run `spy best-ads` or a Brand DNA scrape instead.